The style guide for a newsroom's editing agent keeps picking up changes nobody asked for. The developer added "do not modify the guide" to the prompt but wants a guarantee stronger than a request.

If the guide lives in a Claude Managed Agents memory store (beta), a persistent document collection mounted as a directory in the session's sandbox, the `access` field on the `memory_store` resource is the control. Left out, it defaults to `read_write`, which explains the edits. Each write to such a mount produces a memory version, an immutable record of the change, attributed to the session. The other supported value is `read_only`. Enforcement happens at the filesystem level, so a `read_only` mount rejects writes.

The resource entry in Python, passed at session creation:

```python
{"type": "memory_store", "memory_store_id": store.id, "access": "read_only"}
```